**`code_execution_20260120` and the 20260318 web fetch tool**

`code_execution_20260120` is a dated version of the code execution tool, and the Anthropic Python SDK added support for it in version 0.110.0, released on 2026-06-18. The 20260318 version of the web fetch tool gained support in a later release, version 0.113.0, on 2026-06-29.